After loading Claude conversations into a warehouse table, an analyst's replay tool sometimes shows Claude's answer above the question that prompted it. The query sorts rows by time.

Time is the wrong sort key here. The Claude Compliance API's local session messages endpoint (for Claude Enterprise organizations, covering sessions on users' machines) reconstructs transcripts from captured inference calls. Every message rebuilt from one call carries that call's timestamp, so consecutive messages often share a `created_at` value. A user prompt and the assistant reply can both read `2026-07-09T14:02:11Z`, and a timestamp sort cannot tell which came first.

Preserve the order the endpoint returns, which is oldest first by default. The loader can record each message's position in its own column and sort on that. To recognize a message across loads, use its `id`, which is stable while the turn is retained.